**How to create a service account and add it to a workspace with the Anthropic Rust SDK**

This walkthrough uses beta organization methods of the Anthropic Rust SDK. In the snippets, each lowercase variable ending in `_params` holds the params struct named in the comment above it.

**Step 1: create the workspace.** The request is `POST /v1/organizations/workspaces`, and the result is a `BetaWorkspace`.

```rust
// WorkspaceCreateParams
client.beta().organization().workspaces().create(workspace_params).await
```

If a suitable workspace may already exist, look first with `list(WorkspaceListParams)`, which calls `GET /v1/organizations/workspaces` and returns `Page<BetaWorkspace>`. `retrieve(WorkspaceRetrieveParams)` (GET) and `update(WorkspaceUpdateParams)` (POST) act on `/v1/organizations/workspaces/{workspace_id}` and also return `BetaWorkspace`.

**Step 2: create the service account.** This sends `POST /v1/organizations/service_accounts` and returns `BetaServiceAccount`.

```rust
// ServiceAccountCreateParams
client.beta().organization().service_accounts().create(account_params).await
```

Later, `retrieve(ServiceAccountRetrieveParams)` reads the account with a GET and `update(ServiceAccountUpdateParams)` changes it with a POST, both at `/v1/organizations/service_accounts/{service_account_id}` and both returning `BetaServiceAccount`. To see the organization's accounts, `list(ServiceAccountListParams)` calls `GET /v1/organizations/service_accounts` and returns `Page<BetaServiceAccount>`.

**Step 3: add the workspace membership.** Memberships have their own nested resource.

```rust
// WorkspaceAddParams
client.beta().organization().service_accounts().workspaces().add(add_params).await
```

The call is a POST to `/v1/organizations/service_accounts/{service_account_id}/workspaces` and returns `BetaServiceAccountWorkspaceMember`.

**Step 4: check the result.** On that same nested resource, `list(WorkspaceListParams)` performs a GET on the same path and returns `Page<BetaServiceAccountWorkspaceMember>`.

To undo step 3, call `remove(WorkspaceRemoveParams)`. It sends `DELETE /v1/organizations/service_accounts/{service_account_id}/workspaces/{workspace_id}` and returns `WorkspaceRemoveResponse`.